# Decision guide: the fallback blocks in html-plan

The html-plan skill, part of the html-plan plugin in anthropics/claude-plugins-community, builds plan pages from custom HTML blocks. Its main blocks include `doc-mock`, `doc-calls`, `doc-schema`, `doc-code` and `doc-ask`. The runtime also ships `doc-flow`, `doc-tree` and `doc-draft`, and the skill's blocks reference tells authors to use those three only when no main block fits. Check the main set first, then work through these questions.

**Do you need to show parts and their connections?** Choose `doc-flow`. Keep it to at most 12 nodes in 2–3 columns. Its text declares nodes such as `db   = scheduled_messages [db]`, places them with grid rows such as `| api | db |`, and connects them with labelled arrows such as `api -> db : insert`.

**Is the point which files exist?** Choose `doc-tree`, an indented listing written as text. A `+` marks a new entry, a `~` marks a changed one, and a note follows `#`.

```html
<doc-tree caption="One new folder.">
<script type="text/plain">
server/src/
  + scheduled/     # all new
  ~ mail/send.ts   # called, not changed
</script>
</doc-tree>
```

**Should the reader rewrite a long piece of text?** Choose `doc-draft` and give it an `id` and a `label`. Whatever the reader changes comes back as a diff.

**Are there just a few steps in order?** No special block is called for. The reference recommends plain cards in columns:

```html
<div class="cols"><div class="card"><h4>1 · Reader</h4><p>…</p></div>…</div>
```